`FATAL: no agent or environment ID` is an error from the Linear × Claude Managed Agents bridge (`anthropics/claude-quickstarts`) concerning `claude-lock.json`, the lockfile that stores the agent and environment IDs. Either no lockfile sits beside `package.json`, or the lockfile lacks one of the two IDs. The cause is that `ant apply agents environments` has not run in this directory, was run from another directory (leaving the lockfile there), or stopped partway. Run it again from the bridge's directory and read any error it prints:

```bash
ant apply agents environments
```